A local reporter notices longer lines and thinner shelves at pantries near Columbus and wants to explain why both are happening at once. Nick Davis, Chief Innovation Officer at Mid-Ohio Food Collective, addressed the supply side in Anthropic's case study. Food banks have long depended on the surplus that grocers and manufacturers could not sell, and that flow is shrinking. "As grocers get better at supply chain management and demand forecasting, some of the supply that used to end up at food banks is captured before it reaches us," Davis said. In the Food Collective's central and eastern Ohio service area, the drop coincided with changes to SNAP and disruptions to federal and state funding. The number of people asking for help has also nearly doubled compared to before the pandemic.